**I've used Alteryx for years. Can Claude's Alteryx plugin work on my macros and analytic apps, or does it only create new workflows?**

It handles more than new workflows. The alteryx-designer skill, part of the Alteryx plugin in the Claude plugin marketplace on claude.com, covers three kinds of Alteryx work: workflows, macros and analytic apps. The listing names `.yxmd`, `.yxmc` and `.yxwz` artifacts among what it works with.

Creation is one of six listed actions. The skill can inspect, build, edit, run, repair and validate, which means that fixing or checking something you already have falls within its description just as building from scratch does. Data preparation and reconciliation are among the uses the listing gives for alteryx-designer.